**Variance decomposition and narrative**

A total variance shows how far a figure moved but not why. Anthropic's finance plugin, published in the knowledge-work-plugins repository, addresses the second question in its financial-statements skill, which breaks a total variance into seven component drivers.

Three drivers concern quantity, price and composition. The *volume/quantity effect* values the change in volume at the prior period's rates. The *rate/price effect* applies the change in rate or price to the current period's volume. The *mix effect* captures a shift in composition between items that carry different rates or margins.

Three more concern whether and when an item appears. *New/discontinued items* are present in one period but not the other. *One-time/non-recurring items* are not expected to repeat. The *timing effect* covers items that shift between periods, and the skill notes that this is not a true change in run rate.

The seventh driver is the *currency effect*, the impact of foreign exchange (FX) rate changes on translated results.

Decomposition is the third of six steps that the skill tells Claude to take for every material variance, that is, every variance large enough to require investigation:

1. Quantify the variance ($ and %).
2. Identify whether it is favorable or unfavorable.
3. Decompose it into the drivers described above.
4. Give a narrative explanation of the business reason.
5. Assess whether it is temporary or represents a trend change.
6. Note any actions required, such as further investigation, a forecast update or a process change.

The skill describes itself as assisting with financial statement workflows without providing financial advice. It says qualified financial professionals should review all statements before use in reporting or filings.